Sofia is packaging a small Claude Code plugin and dislikes creating a separate file for each scrap of configuration. She wants to know which parts can live directly in the manifest.

In `plugin.json`, every component key accepts a path relative to the plugin root. Some keys accept more. `hooks`, `mcpServers`, `lspServers`, and `experimental.monitors` also take inline configuration. `commands` also takes an object map. `mcpServers` also takes MCP bundle paths and URLs.

```json
{
  "name": "deploy-tools",
  "outputStyles": "./styles/",
  "mcpServers": "./bundle.mcpb",
  "commands": {
    "about": { "content": "Explain what this plugin provides." }
  }
}
```

Here `outputStyles` is a plain path, `mcpServers` points to a bundle, and `commands` defines a command inside the manifest. Keys outside those lists, such as `agents` and `skills`, take only paths, so Sofia still needs files for them.